**Which OAuth scopes Claude Desktop requests from GitHub**

By default, a user signing in to the local GitHub connector through an OAuth app is asked for `repo read:org read:user`. An admin of Claude Desktop on third-party inference can request a different set, such as `repo read:org`, written as a space-separated string. Two conditions apply: the entry needs a `clientId`, and GitHub Apps ignore the setting. The optional field that carries it is `scope`:

```json
{"name": "GitHub", "server": "github", "clientId": "OAUTH_APP_CLIENT_ID", "scope": "repo read:org"}
```